# Decision guide: everyday needs in Claude Desktop v3.1623.0

Claude Desktop v3.1623.0 shipped on 2026-10-20. Each need below is matched to what that release offered.

**You are short of disk space.** Use Storage, which the release added to Settings. It reports how much space Claude takes and frees some by removing inactive Cowork tasks and Code sessions. A low disk space warning opens it, as does typing `/storage` in Cowork or Code. Third-party deployments were left out at first and received it in v3.6556.1 (2026-10-22), under Settings > This computer > System. There it also deletes inactive chats, and `/storage` works in Chat as well as Cowork and Code.

**You have a design in Cowork and want it built.** Open the menu under the design's name and choose Hand off to Claude Code. The option either opens Claude Code with a prompt to build the design in your codebase or gives you that prompt to paste.

**You want to view a page during an SSH session.** The Browser pane became stricter in SSH sessions, as a breaking change. Type localhost and private-network addresses yourself, because they open no other way, and note that localhost means your own computer. An intranet site at a public-looking name does not open there, typed or not. Expect to sign in separately in each session, and again after quitting the app.

**You want the new version on an older Windows PC.** Update Windows first. The release set Windows 10 version 2004 (build 19041) as the minimum, and a PC below it keeps whichever Claude version is already installed. The Microsoft Store version did not change.